Anthropic's sample federation rule for Okta has seven top-level fields: `name`, `issuer_id`, `match`, `target`, `workspace_id`, `oauth_scope` and `token_lifetime_seconds`. Under Claude API Workload Identity Federation, it matches the Okta service app's Client ID and the audience, and targets a service account.

```json
{
  "name": "okta-pipeline",
  "issuer_id": "fdis_...",
  "match": {
    "subject_prefix": "0oa1b2c3d4e5f6g7h8i9",
    "audience": "https://api.anthropic.com"
  },
  "target": { "type": "service_account", "service_account_id": "svac_..." },
  "workspace_id": "wrkspc_...",
  "oauth_scope": "workspace:developer",
  "token_lifetime_seconds": 600
}
```

The IDs ending in `...` are placeholders for real resource IDs.